Every Monday, Marcus, a team lead at a logistics startup, wants a printout of the ten latest agent conversations in the routing project. His draft script fetches the whole history, sorts it by date by hand, and slices off the top ten.

The manual sort is unnecessary. In the TypeScript Agent SDK, `listSessions()` returns past sessions ordered by their `lastModified` time, descending, so the first item in the array is the newest session. Setting `limit: 10` together with the project directory therefore yields the ten most recent sessions directly:

```typescript
import { listSessions } from "@anthropic-ai/claude-agent-sdk";

const sessions = await listSessions({ dir: "/path/to/project", limit: 10 });

for (const session of sessions) {
  console.log(`${session.summary} (${session.sessionId})`);
}
```

Each line shows a session's display title and its ID, newest first. If Marcus drops `dir`, the search covers all projects.